Grace's script prints whatever Claude returns and raises an error on anything other than text or a tool request. It occasionally crashes on the very first item of a response, before any tool has run.

A response from the Claude API holds a list of content blocks in `response.content`, and in tool-use work the model may emit a leading thinking block. Code that loops over the list should therefore handle `thinking` and `redacted_thinking` blocks alongside `text` and `tool_use`. The Claude Cookbook's parallel tools recipe, which uses the Anthropic Python SDK with `claude-sonnet-5-5`, does it this way:

```python
for block in response.content:
    match block.type:
        case "text":
            print(block.text)
        case "tool_use":
            print(f"Tool: {block.name}({block.input})")
        case "thinking" | "redacted_thinking":
            pass  # the model may emit a leading thinking block; nothing to print
        case _:
            raise ValueError(f"Unexpected block type: {block.type}")
```

With the extra case in place, Grace's script skips those blocks and still flags types it doesn't recognize.